**Where finished results go after the model has paused**

Suppose the model started two long tool calls through the Claude beta Messages API, paused, and both have now finished. The next request carries three `tool_result` blocks. Two of them hold the finished outputs, each matched to its original call by that call's `tool_use_id`. The third is the response to the pause itself, which was a call to the `wait` tool (`type: "wait_20261101"`) and gets a `tool_result` of its own.